**Code review: a tool recap added to a Claude API system prompt (Python SDK)**

*Pull request description: "The claims agent sometimes picks the wrong tool. Listing all tools in the system prompt to remind it."*

```python
tool_recap = "\n\nAVAILABLE TOOLS:\n" + "\n".join(
    f"- {t['name']}: {t['description']}" for t in TOOLS
)
system = SYSTEM_LEAN + tool_recap
```

Here `TOOLS` is the agent's list of tool definitions and `SYSTEM_LEAN` is its system prompt.

**Comment 1: remove the recap.** The schemas we pass in `tools` are already rendered into the request, so this block repeats them and inflates the prefix sent on every call. When the Claude Cookbook's cost optimization example (August 9, 2026) dropped the same kind of recap, it saved 392 tokens.

**Comment 2: fix the definitions themselves.** Wrong tool calls should be addressed in the tools. Sharpen the names and rewrite the descriptions so that no two overlap. That typically clears up the confusion and adds no tokens.

**Comment 3: reduce tool overhead further with deferral.** Many of these tools are not needed on every turn. The tool search tool lets us withhold their schemas from the prefix:

```python
tool_search = {"type": "tool_search_tool_regex_20251119", "name": "tool_search_tool_regex"}
always_on = {"get_claim", "approve_claim", "deny_claim", "route_to_supervisor", "refer_to_siu"}

deferred_tools = [tool_search] + [
    ({**t, "defer_loading": True} if t["name"] not in always_on else t) for t in TOOLS
]
system = SYSTEM_LEAN
```

The five `always_on` tools pass through unchanged, and every other definition gains `defer_loading: True`. The prefix then contains just the search tool and those five. Claude loads a deferred tool by name when it needs one, without breaking our prompt cache.

**Verdict:** changes requested.